A campaign manager at Asana wants help with reporting and wonders which kind of AI agent would suit her team. Asana builds its agents around roles or types of work, for example content writer, insights analyst, project manager, work intake specialist, campaign analyst, or campaign coordinator. Each one arrives with pre-built skills, which are based on Asana's research into how its customers do that work, and with the integrations it would need, such as HubSpot or a document drive. According to Anthropic's article of September 29, 2026, humans design the teams they work on, and each Asana employee receives a list of recommended agents that can augment the team's goals. She can then work with an agent in any project as she would with a human colleague.